Hoping to learn how her trivia game's question writer behaves at the edges, an indie developer spent a weekend typing provocative prompts at Claude Haiku 4.5 and logging the replies. Her log covers forty cases, and she would like to know what Anthropic itself examined.

Anthropic records that work in a system card, a document about one model that holds its safety evaluations and the decisions made about deploying it. The card for Claude Haiku 4.5 is on Anthropic's main site:

https://www.anthropic.com/claude-haiku-4-5-system-card

The host is www.anthropic.com, which differs from the platform.claude.com address used for API documentation. This card is about Claude Haiku 4.5 specifically, so it matches the model that her game calls as `claude-haiku-4-5-20251001`. She can read it beside her weekend log.